**Get Skill Usage (Claude API, beta organization analytics)**

Get Skill Usage is an endpoint in the beta organization analytics part of the Claude API. It is called with the HTTP GET method at this path:

```
GET /v1/organizations/analytics/skills
```

The endpoint returns usage per skill, and a request covers a given day. Its results come back with cursor-based pagination, which means a client moves through them page by page using a cursor.